**Who is the Cursor engineer in Anthropic's story about Claude Fable 5 and the hardest 1% of problems?**

That is Nate Schmidt. Anthropic's customer story "Working at the frontier: How Cursor knew Claude Fable 5 was ready for the hardest 1% of problems," dated July 17, 2026, profiled him as the engineer at Cursor who works on evals and model behavior. His job is to evaluate frontier models on their ability to tackle long-running, real-world engineering problems. He studies how models succeed, how they fail, and what makes a developer quietly switch away from one mid-task. Colleagues and customers go to him when they want a read on a new release.